Looking in Messages.app for a group's identifier will not help when setting up the Claude Code iMessage plugin, because the app does not show it. One way to find it is to inspect `chat_messages` tool output and take the value of `chat_id`. Another is to read the server's stderr log when a group message has been dropped. The value found either way, of the form `iMessage;+;chat…`, is the chat GUID.